Starting with a fresh workspace is recommended when a Claude Platform team brings its own AWS KMS key, because anything already in a workspace keeps being held under Anthropic's key. Whether new or old, the workspace must be one that retains data. Claude Enterprise has a different concern: certain features are switched off or work differently, and the organization should know which ones in advance. Both points are prerequisites for customer-managed encryption keys (CMEK).